A logistics company keeps its Slack assistant's settings in a Terraform repository, reviewed like any other code. The platform engineer wants the repository to describe what Claude really does in the dispatch channels, but administrators can still click through claude.ai and change things by hand.

Claude Tag read-only mode fits this goal. It is a setting for the whole organization that limits manual changes to Claude Tag in two places: claude.ai and Slack. With it on, Claude is more likely to keep behaving as the pipeline set it. Here "pipeline" means whatever calls the Claude Tag API, whether Terraform configuration or plain scripts.

The engineer asks an organization owner to turn on **API / Terraform read-only mode** in claude.ai. The Claude Tag API is in beta and is available to Claude Enterprise organizations only.